**My understanding is that /kb-article discourages two articles linking to each other but allows exceptions. Have I got that right?**

Yes. Among its linking best practices, the /kb-article skill in the customer-support plugin of Anthropic's knowledge-work-plugins repository says to avoid circular links in a knowledge base. A circular link here means article A links to article B and B links back to A. The skill's rule is that if A links to B, B shouldn't link back to A "unless both are genuinely useful entry points." So the default is a one-way link, and the return link is allowed only on that condition: both articles have to be useful places for a reader to start.